**Q: I'm an Owner in our parent company's Claude organization, but I need to set up Claude Tag for a subsidiary's organization where I'm not. My role should carry over, right?**

It doesn't. Roles are assigned per organization, so being an Owner in one Claude organization gives you nothing in another. Setting up Claude Tag (Claude working in Slack channels, on Team and Enterprise plans) requires the Owner role in the specific organization being set up. The reason is that setup pairs a Slack workspace and turns Claude Tag on, and only an Owner can do either of those.

You have two ways forward: ask an Owner of the subsidiary's organization to run setup, or have one promote you at `claude.ai/admin-settings/members`.